A mobile developer asks Claude in Slack to fix a flaky test and adds "Done when CI is green." His team's channel, though, has no link to the system that runs the builds, so the finish line he wrote is one that Claude can't see.

In Claude Tag (Claude in Slack), a task's end condition must be observable by Claude. "Done when CI is green" requires access to CI. A channel reaches outside systems through its connections, the tools that an admin linked for that channel. When the proof lives in a system the channel isn't connected to, the condition should be changed to one that the requester closes.

He rewrites the ending so that the check falls to him:

```text
@Claude fix the flaky login test and post the diff here for my approval.
```